**Design note: constraints to record before adopting dreams**

A dream is the Claude Managed Agents job in which Claude reviews past sessions to curate an agent's memory store. A team planning to use dreams should write these platform constraints into its design.

*Availability.* The feature is a research preview on the Claude API. Access is requested at https://claude.com/form/claude-managed-agents, and the beta headers are `dreaming-2026-04-21` and `managed-agents-2026-04-01`.

*Data retention.* Dreams do not qualify for zero data retention (ZDR). The one exception is self-hosted Managed Agents under Legacy ZDR. Sessions are stateful resources, and a session's transcript persists until you delete it.

*Input size.* Each dream runs asynchronously on one pre-existing memory store plus between 1 and 100 sessions. Claude verifies, deduplicates and reorganizes the store and searches the transcripts for patterns worth adding. A backlog of more than 100 sessions does not fit in one dream.

*Model choice.* The `model` named at creation runs the dreaming pipeline, and thirteen models are supported: `claude-haiku-5-5`, `claude-sonnet-4-6`, `claude-sonnet-5`, `claude-sonnet-5-5`, `claude-sonnet-5-6`, `claude-opus-4-7`, `claude-opus-4-8`, `claude-opus-5`, `claude-opus-5-5`, `claude-opus-5-6`, `claude-fable-5`, `claude-fable-5-1` and `claude-fable-5-2`.

*Alternative design.* A team that wants more control can build its own dream. The Claude Cookbook recipe "Dreaming with a dynamic workflow" shows how, with the developer selecting the prompts and models, the timing, the transcripts to read and the way they are processed.